**When an MCP server doesn't recognize a task ID**

Claude Code doesn't give up at once when a Model Context Protocol (MCP) server signals that it doesn't know the task being polled. Retries run for roughly five minutes in cloud sessions and claude.ai chats, ending in a report that the server no longer knows the task. A background task outside the cloud gets up to five minutes of repeated requests, after which Claude is told that the outcome is unknown. The response that triggers this handling is JSON-RPC error `-32602`.